Claude Sonnet 5.5 might ignore a reminder that follows every tool result. This affects the tool loop pattern for turn-scoped system messages, in which an application appends a `role: "system"` message with `clear_at: "next_user_message"` after the tool results. On Claude Sonnet 5.5, those reminders should be sent less often. Turn-scoped messages are a Messages API beta that requires the header `mid-conversation-system-clear-at-2026-08-21`.